# Design note: who owns the conversation in a threaded chat service

**Context.** A chat service calls the Claude Messages API with message threads (beta), so that most turns send only new messages and name the previous response `id`. Users often pause between messages, sometimes for a long while.

**Constraint: the server copy is temporary.** A message thread is best-effort. Five minutes without a request is enough for it to expire. Every response that the API stores resets those 5 minutes, so a brisk conversation stays alive, while a user who steps away for ten minutes comes back to an expired thread. Deletion follows no more than 1 hour after the last use.

**Constraint: storage is silent.** A successful response doesn't indicate whether the API kept that turn. The service finds out only when the next continue request works or fails with `thread_not_found`.

**Decision.** The service's own transcript is the source of truth. It records each user message and each reply from Claude, and it treats the thread as an optimization that may vanish. The recovery path ships with the first version.

**Sending logic.**

1. Normal turn: send a continue request from the latest response `id`.
2. On `thread_not_found`: replay, meaning send the whole transcript with `system` and `tools` in a fresh `"thread": {"type": "create"}` request, then adopt the new response's `id` for the next turn.
3. On `thread_not_found` again straight after the replay: stop using `thread` for this conversation and send it statelessly. The API may not be able to store it, and very large conversations are one example.

Step 3 keeps the service from creating threads over and over for a conversation that the API won't hold.